**The default async streaming `Executor` in the Anthropic Java SDK**

The default `Executor` for asynchronous streaming in the Anthropic Java SDK is a cached thread pool. It is dedicated to streaming, and each client has its own. It lets a call such as `client.async().messages().createStreaming(params).subscribe(...)` stream a Claude API response without blocking the current thread. You can replace this default for one stream by passing an executor to `subscribe()`, or for a whole client with the builder method `streamHandlerExecutor`.